"It's a one-line fix, do we really need the whole list?" asks Mei, a developer at an education nonprofit, ten minutes before pushing a small change. Her teammate suggests sorting out a way back only if something breaks.

The tips in the `/deploy-checklist` skill, part of the Engineering plugin in Anthropic's knowledge-work-plugins repository, address both remarks. The first tip says to run the checklist before every deploy, even routine ones, because checklists prevent "I forgot to..." moments. Another says to include rollback criteria: "Decide when to roll back before you deploy, not during."

A further tip, "Customize once, reuse", covers the effort of repeating it. The skill invites users to describe their stack and says it will remember their deploy process. Mei describes her stack, agrees on rollback criteria with her teammate, and works through the checklist before shipping the fix.